**Reading an MCP token's claims without printing the token**

Sometimes you want to look at what an OAuth access token for a Model Context Protocol server contains without the token value appearing in your terminal. Among the ways to inspect MCP Inspector auth state, `mcpdo` covers this case: pass the server URL to its `auth/show` subcommand, and it outputs the decoded claims while always withholding the token.

```bash
mcpdo auth/show <url>
```